**Enabling browser uploads in TypeScript**

For Claude to upload files from `/task/uploads` while downloads land in `/task/downloads`, start with a driver class that implements `file_upload` (`MyBrowser` below) for the Anthropic TypeScript SDK's browser toolset, which is in beta. Its options object enables the member under `configs`, supplies the required `confirm` callable from your own `makeConfirm()`, and passes your `urlPolicy` function. The directories go in `filePolicy` as an instance of `BetaNodeFilePolicy`, imported from the `toolsets/node` path.

```typescript
import { BetaNodeFilePolicy } from "@anthropic-ai/sdk/helpers/beta/toolsets/node";

const filePolicy = new BetaNodeFilePolicy({
  uploadRoots: ["/task/uploads"],
  downloadDir: "/task/downloads",
  exposeDownloadPaths: false
});

const browser = new MyBrowser(backend, {
  configs: { file_upload: { enabled: true } },
  confirm: makeConfirm(), // required for file_upload
  urlPolicy,
  filePolicy
});
```